# Value Systems in the Evaluation of Research

"Value is in the eye of a belief system" is the key insight of Optimization Function Selection, a reference file of the scientific-problem-selection skill in Anthropic's bio-research plugin. Phase 7, the Value System Discussion, is the point at which the reference has Claude talk explicitly with the scientist about what that person believes matters.

Four reflection questions structure the conversation. The first concerns drive: discovery and understanding, enabling others, solving problems or building things. The second asks what would bring pride, with a paper in Cell, Nature or Science, a tool used by hundreds of labs, a treatment reaching patients and the opening of a new field as candidates. The third asks how the scientist wants to be remembered, for instance as the person who "Discovered X" or "Built Y that enabled Z." The fourth asks whose approval matters: specific senior scientists, the broader community across fields, practitioners who use tools, or people whose lives are improved.

None of these questions has a wrong answer, according to the reference, but alignment matters in three places. The project should match the scientist's value system, the evaluation framework should match the type of project, and communication should lead with the framework.

Differences in values also appear elsewhere in the workflow. A time horizon mismatch arises when reviewers want immediate impact from long-term fundamental research, and the reference traces it to different value systems about when impact should materialize. The suggested remedy is an explicit time horizon backed by historical examples of similar timelines. Likewise, where the standard frameworks of basic science, technology development and invention do not fit, a custom metric can be proposed. The stated grounds are a specific underserved need, a core value proposition that standard metrics miss, an emerging area without established norms, or work that crosses traditional boundaries.